Suppose a Team or Enterprise organization wants Claude to view Linear issues without creating new ones or changing their status. An Owner can set this for the whole organization, with no override for individual users, through connector action restrictions. The same control can keep Claude reading email while barring it from sending. It never adds access beyond what the connected service permits: a user without write permission in that service can't make the change, even if the write action is allowed in Claude.